**Q: New admin here. Do I have to prepare anything in Slack for the last step of Claude Tag setup, like a special channel?**

Have a public channel ready. The last step, Launch Claude Tag, is where you add Claude to channels and turn Claude Tag on, and it asks you to select at least one public Slack channel. It doesn't need to be new: pick any existing public channel, or create one for your pilot.

That same channel is a place where you can verify your setup afterward. Your choices on this step are saved only when you click **Launch Claude Tag**. Claude Tag is available on Team and Enterprise plans, and only an Owner of the Claude organization can turn it on.